After a switch to a different Claude model, for example `claude-fable-5-1`, an agent's interface may stop printing the commentary that used to sit between tool calls as text. That symptom has a specific remedy on the Messages API. The request sets `thinking.display` to `"updates"` and carries the beta `thinking-display-updates-2026-08-18`, and the app then renders any thinking block whose text isn't empty. The notes that appear this way are called progress updates, and the setting that reveals them is in beta.